On his second week at a hospital supply distributor, a new analyst is asked to report on order volumes. He has no idea which of the company's many data collections to use, what fields they hold, or which ones colleagues consider reliable.

Because the distributor runs Qlik Cloud, the Qlik listing in the Claude Marketplace fits his problem. Once Claude is connected to the company's Qlik Cloud tenant, he can search and explore three kinds of content: apps, datasets and data products. He can then inspect their schemas, profiles and trust scores. In practice, he searches for order data, checks a candidate's schema to see how it is structured, reviews its profile, and looks at its trust score before building the report on it. The listing is at claude.com/marketplace/plugins/qlik.